An agent in Claude Code may stop with `Agent terminated early due to an API error`, or a session may report `Fable is experiencing high load` or `Opus is experiencing high load`. A request can also end in `API Error: No response from API`, `API Error: Repeated 529 Overloaded errors` or `API Error: 500 Internal server error`. The wording differs, but all six messages are classed the same way in Claude Code: they are server errors.